**Migration note: moving linked billing traffic from `/v1/chat/completions` to `/v1/messages`**

Linked billing (Claude Platform OAuth, beta) bills a customer's Claude organization for Claude API requests. Changing endpoints changes how refusals are read.

**Before.** `/v1/chat/completions` doesn't send the linked billing error code. Its `error.type` is `invalid_request_error`, and the error type, such as `billing_error`, sits in `error.code`. A handler matches on HTTP status and `error.code`, then follows every error entry that fits, because the two `402` errors are indistinguishable there, as are the `403` errors.

**After.** `/v1/messages` supplies the code in `error.details.error_code`, and the Anthropic SDKs expose it under these names:

| Language | 402 | 403 | Code accessor |
| --- | --- | --- | --- |
| Java | `PaymentRequiredException` | `PermissionDeniedException` | `errorCode()` |
| PHP | `PaymentRequiredException` | `PermissionDeniedException` | `getErrorCode()` |
| C# | `AnthropicPaymentRequiredException` | `AnthropicForbiddenException` | `ErrorCode` |
| Ruby | `Anthropic::Errors::PaymentRequiredError` | `Anthropic::Errors::PermissionDeniedError` | `error_code` |
| Go | `*anthropic.Error` | `*anthropic.Error` | `ErrorCode()` |

Go uses one type for every status, so check its `StatusCode` first.

**Logging.** Continue to log the whole `error.message` and the request ID of each refusal, but read the ID from `request-id` where the old code read `x-request-id`.

**What stays the same.** A `401` for an access token already has the `/v1/messages` form and the `request-id` header on both endpoints. One source of that error is a stale token. Each customer access token is valid only for the connection (the link between the customer's organization and your user profile) that issued it. After that connection ends, the token can get `401 authentication_error` or 403 `user_profile_billing_not_authorized`, even if the customer has linked again. Store and use the new connection's access token.